A PHP forum plugin summarizes long threads with Claude, and each site owner chooses which provider to connect. The plugin's author wants declined summaries retried on a backup model and asks whether one code path can serve every customer.

It can't, because the Anthropic PHP SDK's refusal fallback mechanism depends on the provider:

- **Server-side support available:** pass `fallbacks: [['model' => 'claude-opus-4-8']]` and `betas: ['server-side-fallback-2026-07-01']` to `$client->beta->messages->create()`. This beta option is the default to include for Claude Fable 5.2.
- **No server-side support:** give the client a `RefusalFallbackMiddleware` with that provider's model ID, and the SDK retries `->beta->messages` calls.
- **`MantleClient` (Amazon Bedrock) and `Foundry\Client` (Microsoft Foundry):** write the retry yourself when `stopReason` is `'refusal'`. Through at least SDK 1.22.0, these two clients have no `->beta`.

Claude Fable 5.2 itself isn't available on `MantleClient`.